**Worked example: tracing a topic with the Slack plugin's `find-discussions` command**

This walkthrough follows the instructions in `find-discussions`, a command of the partner-built Slack plugin in Anthropic's knowledge-work-plugins GitHub repository. The scenario is invented for illustration. Suppose a user wants to know what colleagues have said about moving the team's weekly meeting.

*First search.* The command has Claude begin with the `slack_search_public` tool, wording the topic as a natural language question so that the search yields semantic results. Here the question might be "Should we move the weekly team meeting?"

*Fallback search.* Imagine that only one message comes back. Sparse semantic results are the condition for a follow-up, so Claude is told to run a keyword search built from key terms in the topic, such as "weekly meeting" and "move".

*Writing the entries.* Say the searches turn up three discussions, two about the meeting time in different channels and one about the meeting room. The command asks for results organized by relevance, and each discussion gets four details:

- the name of the channel
- the person who started it
- a brief summary of the conversation
- the date

*Grouping and highlighting.* Because the two conversations about timing are related and span more than one channel, the command has Claude place them together. It also calls for highlighting conclusions, decisions or unresolved questions. If one thread settled on a new day, that decision would be called out. If the room discussion ended with nobody answering who would book the space, that would be flagged as an open question.